**Fingerprint connector for developers**

The Fingerprint connector for Claude serves developers as well as people who investigate fraud. Fingerprint's listing in the Claude marketplace says that developers can use it to build and integrate Fingerprint, a device intelligence platform, into their applications. The guidance on offer covers setup, configuration and best practices, and the developer receives it without leaving the conversation with Claude.